Hosts must always be listed for a Claude Tag Bundle credential, but paths may be left unstated. If they are left unstated, the credential goes to every path. A team that wants it used for only some URL paths lists those paths when adding the credential through the Claude Tag API (beta, Claude Enterprise organizations only). The mandatory host list is `allowed_hosts`, and the optional path list is `path_prefixes`.